**Q: I got a 412 with `heartbeat_precondition_failed` on a work item in my Claude API environment. What is it telling me?**

In the Claude API's beta Environments Work endpoints, `heartbeat_precondition_failed` is an error with HTTP status 412. It means that the `expected_last_heartbeat` value does not match the heartbeat that the server has stored for the work item. The consequence is that another worker may hold the lease on that item. The error indicates this as a possibility and does not confirm it.

For more information, look at the error's `details` field, a `BetaHeartbeatPreconditionFailedErrorDetails` object. Its `current_state` shows the lease as the server holds it, including the stored heartbeat timestamp in `last_heartbeat`.